Spotting the day a Claude model's token use jumped calls for daily rows, whereas ranking models by total consumption needs only one row each. Both views come from `GET /v1/organizations/analytics/usage` in the Usage and Cost Analytics API with `group_by[]=model`: adding `time_bucket_width=1d` produces the daily series, and leaving the parameter off collapses each model to a single whole-range row. Other breakdowns use `api_key_id`, `workspace_id`, `service_tier` or `context_window` as the `group_by[]` value, though the key, workspace and service tier splits do not apply to a Claude Enterprise organization.